Create a Message Batch (`POST /v1/messages/batches`), the Claude API endpoint that submits many Messages requests at once, has four endpoint-specific error codes that arrive with HTTP status 400:

- `claude_code_key_creator_not_member`
- `cmek_key_disabled`
- `organization_on_hold`
- `workspace_human_review_disabled`

Each one is delivered as the value of `error.details.error_code` in the response body. The endpoint can return the Claude API's general HTTP errors as well.